**Security reviewer asking: with a workspace per tenant, is isolation enforced by the cloud or by our own code? We're comparing Claude Platform on AWS with Claude Models on Google Cloud (Anthropic managed).**

The answer differs. On Claude Platform on AWS, identity and access management (IAM) policies can limit each IAM principal to one customer's workspace, so the cloud does the enforcing for API calls. Watch the Claude Console, though: a session there spans the whole organization, and some of its pages bypass IAM checks.

On Claude Models on Google Cloud (Anthropic managed), tenant separation rests on your application sending the correct workspace ID. IAM roles there are granted on the project and apply to all of its workspaces, so review your routing code.